A tabletop role-playing companion narrates campaigns that last dozens of sessions, and its developer has turned on automatic summarizing of old turns. Now she needs to know where the summary shows up in a reply so her parser can separate it from the narration.

Threshold compaction on the Messages API (the `compact_20260112` edit, beta header `compact-2026-01-12`) returns the summary as its own content block. That block has type `compaction`, sits first in the assistant response, and holds the summary text in `content`. An example response looks like this, with a `text` block following:

```json
{
  "content": [
    {
      "type": "compaction",
      "content": "Summary of the conversation: The user requested help building a web scraper..."
    },
    {
      "type": "text",
      "text": "Based on our conversation so far..."
    }
  ]
}
```

Her parser should branch on each block's `type`. A summary can still include confidential values, so it shouldn't be shown to players.